A target typed at the end of a Claude Code plugin eval command can be swallowed by the option before it. In `claude plugin eval --tag smoke .`, the `.` becomes another tag value instead of naming the plugin directory. The correct order puts the target first:

```bash
claude plugin eval . --tag smoke
```

Four options cause this: `--tag`, `--allow-tools`, and `--disallow-tools` (v2.1.299 or later) consume a list, while `--json` consumes an optional path.